**Questions and answers: CircleCI's Chunk and the Claude Agent SDK**

*What is Chunk?*
Chunk is CircleCI's autonomous agent for CI/CD maintenance. It was built with the Claude Agent SDK, a collection of tools that helps developers build agents on top of Claude Code.

*Why did CircleCI choose Claude?*
Developer experience decided it. The SDK offered a clean, well-documented interface that made development quick. With MCP integration, the team could connect to its existing development tools without coordination overhead.

*Did security or model quality play a part?*
CircleCI's team concluded that Claude's security posture satisfied its enterprise requirements. The team also rated Claude the strongest general-purpose model available. Both are CircleCI's assessments.

*How much did the SDK matter, in CircleCI's view?*
Principal Engineer Michael Webster said, "We could not have built Chunk without the Claude Agent SDK." He explained that three years earlier, supporting every language variation, framework integration and toolchain connection would have taken a prohibitive amount of work. Webster also said, "Claude allowed us to bring Chunk to market faster than we would have otherwise."

*How does work reach Chunk?*
There are three routes. A task can fire automatically, for example a periodic run to fix flaky tests. A user can start one, for example to repair a failed build. A person can also send an ad-hoc prompt through Chunk's chat interface.

*What was reported about prompt caching?*
According to Anthropic's case study, CircleCI reached 90%+ prompt cache efficiency in production. In practice, context was reused across workflows rather than reprocessed.